A facilities coordinator named Hannah uses a Free Claude account tied to her university email to draft maintenance notices. The university has rolled Claude out to academic departments through campus login, but her office was not included, and she wants to know whether she can still get in.

The answer turns on one setting in the university's Claude for Education account: "Enforce SSO for Claude.ai". SSO stands for single sign-on. If that setting is not enabled, users with existing Free, Pro, or Team accounts under their university email who are not added to the SSO application can still access those accounts. Hannah does so by choosing the "Continue with email" option when she logs in.

If the university enables "Enforce SSO for Claude.ai" while she remains outside the SSO application, she will be unable to access her existing account.